The `user_id` field on a Get Connector Usage row holds a tagged user identifier, for example `user_...`. Get Connector Usage is the endpoint `GET /v1/organizations/analytics/connectors`, available to organizations on a Claude Enterprise plan with an API key that has the `read:analytics` scope. The field is present only when the request grouped by `user_id`, as in `group_by[]=user_id`.